# Decision guide: which `supported` flag to read in `anthropic_models`

The `anthropic_models` data source of the Anthropic Terraform provider (`anthropics/anthropic`) describes each model through an object at `items.capabilities`. Many read-only Booleans inside it share the name `supported`, so the path decides which question gets answered.

**You need to know whether a model accepts PDFs or images.** Read `items.capabilities.pdf_input.supported` for PDF content blocks or `items.capabilities.image_input.supported` for image content blocks. These two objects, like `async_tools`, `batch`, `citations` and `code_execution`, have `supported` as their only attribute.

**You intend to use one specific effort level.** Effort is the `reasoning_effort` capability, and every level has its own flag. For xhigh effort, check `items.capabilities.effort.xhigh.supported`. For max effort, check `items.capabilities.effort.max.supported`.

**You depend on one context management strategy.** The strategies `clear_thinking_20251015`, `clear_tool_uses_20250919` and `compact_20260112` are separate nested objects, and each reports support individually. The flag for the third one is `items.capabilities.context_management.compact_20260112.supported`, and the other two paths differ only in the strategy name.

**You want web search or the code execution tool.** These are the two server tools, and their flags are:

```
items.capabilities.server_tools.web_search.supported
items.capabilities.server_tools.code_execution.supported
```

Either value is true once the model supports at least one version of that tool. It does not mean that every version is supported. A tool that the model supports may also be rejected for an organization, for example when an admin has turned web search off.

The provider is beta pre-release software, and Anthropic states that there may be breaking changes that require updates to a configuration.